**Comparison: the two groups of tools in Pine Labs Payments Assistant**

Pine Labs Payments Assistant, a plugin that connects Claude to a Pine Labs merchant account, lists 13 tools in the Claude marketplace. They fall into a group of nine that deal with payments data and a group of four others, which correspond to the plugin's integration help for developers.

| | Payments-data tools | Remaining tools |
|---|---|---|
| Count | 9 | 4 |
| Names | `get_order_details`, `search_transaction`, `get_settlement`, `get_payment_link`, `get_plans`, `get_subscriptions`, `get_presentation`, `get_merchant_success_rate`, `get_bin_details` | `detect_stack`, `integrate_pinelabs_checkout`, `get_api_documentation`, `list_plural_apis` |

**What each side reads.** The payments, settlement, subscription and reporting tools retrieve data from the merchant's account. The integration tools read a project's dependency files in order to detect its stack, meaning the framework it uses, and the plugin takes API reference material from the live OpenAPI specs.

**What each side produces.** On the data side, the result is retrieved information and an explanation of it, since those tools are read-only. On the integration side, the result is Pine Labs checkout code for Django, Flask, FastAPI, Express, Next.js or Gin, which the developer reviews before applying.

**What they share.** One restriction applies to both groups. According to the listing, no tool in the connector is able to move funds, issue refunds or modify the account.